**My understanding is that Claude only updates its memory after a conversation ends, by summarizing it. Is that still how it works?**

No, that was the earlier approach. As of Anthropic's August 25, 2026 announcement, Claude adds topics to memory while you are chatting, in place of writing summaries once conversations finish. Anthropic's example is a project deadline: if you mention that it moved to September, your next conversation already has that detail, and you never have to say "remember this." You also keep control over the process, because Claude's memory can be paused or reset at any time.